To find tech debt, security vulnerabilities, and opportunities to upgrade across code repositories, and then have those findings remediated directly, a Claude user can run a scan-and-fix capability offered through the plugin marketplace. The capability is called continuous modernization analysis, and it is part of the AWS Transform plugin.